**Questions and answers on Claude Code at PwC**

*Who started the effort?*
Ussama Baggili, the PwC partner who leads legacy and mainframe modernization, built systemized Claude Code workflows that spread into a firm-wide training initiative. Anthropic's customer Q&A with PwC said a 30,000-person training rollout was underway across the firm.

*What does his practice use Claude Code for?*
It often receives last-minute projects on systems such as AS400, supply chain ERP (enterprise resource planning) or healthcare TPA (third-party administrator) systems, where documentation is missing or the code is unreadable because its authors retired. Baggili said that if the client grants access to its code, PwC runs the analysis with Claude Code, quickly provides a deliverable-worthy point of view, and leaves the client with documentation.

*Should non-technical staff begin with chat?*
Baggili thinks not. He rejects the idea that they should start with chat and "graduate" to Claude Code, and holds that starting with Claude Code is a more optimal and natural route into more technical work.

*How does the training's coach plugin reach a trainee?*
PwC's coach plugin, which guides trainees through the training inside Claude Code, is wired into a project distribution. Its `CLAUDE.md` file points to a coaching workflow for Claude. The coach triggers on session start and is visible at the user's first interaction.

*What did trainees produce in the hour?*
According to Baggili, they had initial draft RFP (request for proposal) responses ready for review within 15 to 20 minutes, and draft functional and technical specs within a further 15 to 20 minutes. By the close of the hour they were posting screenshots of their mobile apps in the team chat.